A resumed subagent in Claude Code retains its full conversation history. That history covers all previous tool calls, their results, and the subagent's reasoning. If the subagent spawned background subagents of its own, the results they delivered while it ran are included too. One version caveat applies: before Claude Code v2.1.304, a subagent that Claude messaged or resumed right after it finished could forget its most recent work.